**Q: Getting HTTP 400 when editing an old federation issuer that we archived a while back. Fix?**

That 400 is expected behavior. The Claude API's beta Update Federation Issuer endpoint, `POST /v1/organizations/federation_issuers/{federation_issuer_id}`, refuses to modify archived issuers, so adjusting the request body will not help. A federation issuer is the registered external OIDC identity provider your organization trusts for the jwt-bearer grant, and once that record is archived, the way forward is to create a new issuer with the settings you want. The `BetaFederationIssuer` object has an `archived_at` field alongside `archived_by_actor_id`. Keep in mind that an issuer's `name` is unique within the organization when you pick a name for the replacement.